`allow_package_managers` belongs to the `limited` networking config of a Claude Managed Agents (beta) cloud environment and defaults to `false`. When it is `true`, the sandbox gains outbound access to a set of public package registries and code hosts, in addition to whatever the `allowed_hosts` list names. Anthropic maintains that set of hosts and can change it. With the Python SDK:

```python
environment = client.beta.environments.create(
    name="python-dev",
    config={
        "type": "cloud",
        "networking": {"type": "limited", "allow_package_managers": True},
    },
)
```